For `private_key_jwt` client authentication at a resource authorization server, the MCP Inspector takes a PKCS#8 PEM or a private JWK in `oauth.clientPrivateKey` and holds it in its secret store. Pinning which resource authorization server owns the client credentials is done with `oauth.expectedIssuer`. Both settings are limited to enterprise-managed catalog entries, meaning those that go through the enterprise identity provider (EMA) rather than standard OAuth. An entry becomes enterprise-managed when `oauth.enterpriseManaged` is `true`.